**Guaranteeing a maximum versus nudging depth**

A budget that must never be exceeded on a single request needs a true cap, and a setting that only steers reasoning depth cannot supply one, because it guarantees no particular number of tokens. In the Claude API, the steering setting is `effort`. The cap is `max_tokens`, which limits everything a request outputs, both the thinking and the visible response text, and so serves as the hard ceiling on thinking costs.